When a workload in a self-managed Kubernetes cluster has to reach the Claude API, the cluster's native projected service account tokens can serve as its proof of identity. SPIRE, an issuer of SPIFFE workload identities, is not needed for this route. Anthropic accepts these tokens through Workload Identity Federation (WIF), its mechanism for authenticating workloads by short-lived tokens from an identity provider that the developer brings. A cluster whose pods do have SPIRE Agent available can use WIF with SPIFFE identity tokens, called JWT-SVIDs, as another option.